**Fullscreen mode scrollback across compactions**

Fullscreen mode in Claude Code received a scrollback improvement in version 2.1.224, released August 7, 2026. It concerned compaction, the step that keeps a long session within its context window. Fullscreen mode began keeping the full pre-compaction history in scrollback, however many compactions a session went through. Earlier versions retained only the most recent interval.